So that users learn which integrations really work, each one gets a status mark during setup. A missing integration gets ✗, along with the manual alternative the feature falls back to and how to connect it. One that is configured but can't be probed gets ⚪, with a prompt to confirm in the MCP settings. Only a successful test, such as a simple MCP list or search call, earns ✓; configuration by itself never does. The cold-start-interview skill of the ip-legal plugin in Anthropic's claude-for-legal repository sets this reporting scheme for Claude.